Reading the output token count or the stop reason from a Claude API response in C# means converting the field's name. On the wire these fields are `output_tokens` and `stop_reason`, in snake_case. The Anthropic C# SDK exposes them under PascalCase names, as it does for its properties generally. The stop reason is read from `response.StopReason`, and the token count, which sits under `Usage`, from `response.Usage.OutputTokens`.